Before spending an afternoon customizing his tooling, a freelance programmer wanted some way to judge whether the setup effort would change anything. The "How we Claude Code" workshop at Code w/ Claude 2026 San Francisco, scheduled for May 7, 2026 and led by Anthropic's Thariq Shihipar, planned a direct comparison for this purpose. Attendees would first configure a real repo as Anthropic does internally, with project context files, custom commands, hooks, and subagents; this was the tuned setup. They were then to run one task two ways, once with stock Claude Code and once with the tuned setup. Anthropic's description puts it this way: "Then run the same task stock versus tuned and see the difference for yourself." Attendees would judge the result from their own runs.